**Why header injection for the Claude API pulls from two C# namespaces**

One statement that forwards trace context to the Claude API, in C# code that bypasses the Anthropic SDK, mixes types from separate places. Reading the active span relies on `Activity`, found in `System.Diagnostics` together with `ActivitySource`. Packaging that context and writing it to headers relies on `PropagationContext` and `TraceContextPropagator`, both found in `OpenTelemetry.Context.Propagation`.

```csharp
using System.Diagnostics;
using OpenTelemetry;
using OpenTelemetry.Context.Propagation;

new TraceContextPropagator().Inject(new PropagationContext(Activity.Current?.Context ?? default, Baggage.Current), request, (carrier, key, value) => carrier.Headers.Add(key, value));
```